**Plugin availability depends on the MCP server**

A Claude plugin's reach is set by the type of MCP (Model Context Protocol) server that it references. Adding a plugin that references a remote MCP server makes it available everywhere Claude is used. A plugin that references a local MCP server is more restricted: it works in Cowork and in Claude Code, but it does not work in chat.